**Finished wiring up OAuth on my remote MCP server. How do I check it works with Claude?**

Add the server to Claude as a custom connector, which means adding it by URL, and then run through the auth flow yourself. A few of Claude's requirements are worth checking as you go. Sign-in starts only on a `401`, and a `WWW-Authenticate` header on a `200` response is ignored. For claude.ai on the web, Desktop, mobile, and Cowork, your authorization server has to accept this exact redirect URI:

```text
https://claude.ai/api/mcp/auth_callback
```

Your OAuth discovery, registration, and token endpoints also need to answer within 10 seconds, or Claude counts the flow as failed.